From the default of `medium`, a developer can move the amount of thinking that Claude Opus 5.6 does one step down or up to three steps up. The step down is `low`, and the steps up are `high`, `xhigh` and `max`, for five values in total. This control is the effort level, written in Python as `output_config={"effort": "medium"}` with the chosen value in place. Here a Messages API call asks for `high`:

```python
client.messages.create(
    model="claude-opus-5-6",
    max_tokens=16000,
    output_config={"effort": "high"},
    messages=[{"role": "user", "content": "..."}],
)
```